To let Claude fetch invoices, a finance systems admin added the invoice route to **Path prefixes** in the **Edit connection** dialog. Claude still reports HTTP 403: "request blocked: this credential lists allowed API paths, and this path is not under one of them or could not be read safely".

The accounting API uses an authorization server connection in Claude Tag's federated agent access, and its **Allowed API paths** decide this check. Changing **Path prefixes** doesn't add a path to that list.

She compares the path Claude used with the **Allowed API paths** in her own records. If Claude used the wrong path, she has it use one under a listed path. If Claude needs a path that isn't listed, she changes the allowed API paths, which needs an organization Owner or an admin with full Claude Tag management permission.